**Questions and answers: where people act in the job-post-builder workflow**

The worked example for job-post-builder, a skill in Anthropic's Small Business plugin, walks through a fictional Senior Product Manager hire. Several points in it depend on a person's answer or action.

**What is the user asked at the start?**
After confirming the hiring details it extracted, Claude is expected to ask exactly one question: "do you have an existing job description or offer letter template I should use as the starting point, or should I build from scratch?"

**How do interviewers compare candidates' results?**
They score against a rubric whose 1/3/5 anchors are written for the specific role instead of being generic. The debrief guide has them share scores first and discuss afterward, with the debrief focused on divergent scores.

**What does the user supply during the DocuSign step?**
In Phase 6, Claude opens `https://app.docusign.com` in the browser, confirms login state, clicks "Start → Send an Envelope" and uploads the offer letter. It then asks for the candidate's full name and email address. The candidate is added as Signer, and the user is added as CC only if requested. Claude sets the sample subject `Offer of Employment — Senior Product Manager at [Company Name]` and puts Signature and Date Signed fields on the acceptance line.

**Who sends the offer?**
The user does. Claude saves the envelope as a draft, does not send it, returns the draft URL and tells the user to review before confirming Send.

**What counts as a pass?**
The user opens the draft URL, finds correct signature placement and can send with one click, while the envelope status remains "Draft" until the user acts.